Anthropic's article "Don't let infrastructure slow down your agent build" (December 14, 2026) acknowledges that copying real business data for agent evals can be hard in practice, especially with large data volumes and PII (personally identifiable information). Its recommendation has two parts. Teams should begin with only the tables that the business process reads and writes, and they should agree with data owners on how often those tables are copied and who can see them.